"Be quick" is the only speed instruction in the system prompt of a used-car marketplace's assistant. It still tends to fetch mileage, price history and dealer hours in separate turns, so the developer wants firmer language.

The stronger system prompt for parallel tool use (several tool calls in one Claude API response) supplies it for Claude 4 and later models. It is recommended if the default isn't sufficient. Its first two sentences set the goal and make parallel calling a priority, and its last sentence says which way to lean:

```text
<use_parallel_tool_calls>
For maximum efficiency, whenever you perform multiple independent operations, invoke all relevant tools simultaneously rather than sequentially. Prioritize calling tools in parallel whenever possible. For example, when reading 3 files, run 3 tool calls in parallel to read all 3 files into context at the same time. When running multiple read-only commands like `ls` or `list_dir`, always run all of the commands in parallel. Err on the side of maximizing parallel tool calls rather than running too many tools sequentially.
</use_parallel_tool_calls>
```

Place the whole block, tags included, in the system prompt.